Whenever a developer of a choir's sheet-music organizer starts the graphical view of an agent run, her default browser jumps in front of her editor. She keeps work pages in a different browser and would rather paste the link there herself.

`ant beta:sessions connect <session-id> --web`, from the Anthropic CLI, does two things by default once its local server is up on `127.0.0.1`: it prints the URL of the Claude Managed Agents session viewer, and it opens the browser. Adding `--no-browser` drops the second step and leaves the printed URL:

```sh
ant beta:sessions connect sesn_011CZkZAtmR3yMPDzynEDxu7 --web --no-browser
```

She should paste the URL promptly, because it works once and only within two minutes. The terminal command has to stay running too: the server keeps serving the viewer until she presses Ctrl+C.